**What does a hand-written tool loop look like in TypeScript?**

*I want to control the back-and-forth myself with the Claude TypeScript SDK. What's the pattern?*

Keep calling `client.messages.create` until Claude stops requesting tools. Here `client` is your SDK client, `tools` holds your tool definitions, `messages` starts with the user's prompt, and `runTool` executes the requested function.

```typescript
const getWeather = (city) => `${city} today: 34F, snow flurries`;

function runTool(name, input) {
  switch (name) {
    case "get_weather":
      return getWeather(input.city);
  }
}

while (true) {
  const response = await client.messages.create({
    model: "claude-sonnet-5",
    max_tokens: 1024,
    messages,
    tools,
  });

  if (response.stop_reason !== "tool_use") {
    for (const block of response.content) {
      if (block.type === "text") console.log(block.text);
    }
    break;
  }

  messages.push({ role: "assistant", content: response.content });

  const toolResults = response.content
    .filter((block) => block.type === "tool_use")
    .map((block) => ({
      type: "tool_result",
      tool_use_id: block.id,
      content: runTool(block.name, block.input),
    }));

  messages.push({ role: "user", content: toolResults });
}
```

Any stop reason other than `"tool_use"` means the `text` blocks are the final answer. Otherwise, append Claude's turn, then the results.